**Does fast mode stay on, and how does it end?**

*Worried about cost here. If someone turns on fast mode in one Slack thread, is the whole channel now running at the higher rate?*

No. Claude Tag fast mode (Team and Enterprise plans, once an Owner allows it), which gives faster output at a higher cost per token, covers only the thread where it was turned on. New threads begin at standard speed. A fast thread drops back to standard speed in any of three cases. The first is an explicit command:

```text
@Claude !fast off
```

The second is asking Claude to switch models in that thread. The third is the thread's session being replaced, which happens, for example, when you restart it.